**Claude stops after you click another email**

You send a request in the Claude for Outlook add-in, select a different email in your inbox, and Claude stops. To prevent this, the pane that holds Claude needs to stay open as you move between messages. The action that does so is pinning the Claude pane, and it should be done before the request is sent.